Two engineers discussing which Agent Skill Claude should have available need names that they can cite without confusion, and the person documenting those Skills needs the same. A newcomer wants to infer a Skill's purpose from its name. Whoever maintains the collection wants to sort it, search it and keep it looking like one professional, cohesive library. A single habit serves all of these people: applying a consistent naming pattern to every Skill, as `processing-pdfs`, `analyzing-spreadsheets` and `writing-documentation` do.